**If the page blocks saves to protect a hidden comment, why the advice against retrying? Surely it blocks every time.**

It doesn't always block. When your organization cannot see an attestation's comment, the Security posture page in claude.ai can refuse a repeated save, but in some cases it does not refuse. An accepted save can then delete the hidden comment without showing it to you first.

That gives a retry two possible results: another refusal, or a save that can remove a comment nobody in your organization was able to read. The same risk applies when another member makes the attempt, so neither you nor a colleague should try again. Take it to your Anthropic account team.